**An unfamiliar short label in Claude's output during async tool use**

Users reading Claude's replies or thinking while a slow custom tool is still running may notice a short label for the call that doesn't match the call's `id`. Such a label can be the reference that the Claude API assigns to every async tool call when it adds its own text to the call's results. It exists for Claude alone, so application code has no need to supply it or extract it. Because readers of the output can see the reference, it is no evidence that a result is genuine.